**Fetching the STS issuer URL from a terminal**

*I rarely open the AWS console. Can I get the issuer URL for Claude Workload Identity Federation from a shell?*

Yes. This Python one-liner uses boto3 to print the account's outbound federation info, which is the programmatic way to retrieve the URL:

```bash
python3 -c "import boto3; print(boto3.client('iam').get_outbound_web_identity_federation_info())"
```

Enable outbound web identity federation for the AWS account first, since that flag is off by default. The console equivalent is the **Get Token Issuer URL** field, shown on the **IAM > Account settings** page once federation is on. The value looks like `https://<uuid>.tokens.sts.global.api.aws`, is unique to your account, and is what you register with Anthropic as the federation issuer's URL.